**Q: I've always grouped expenses as COGS, R&D, S&M and G&A, and I believe that's the more common layout for US companies. Does Anthropic's financial-statements skill agree?**

It does. That grouping is classification by function, and the finance plugin's financial-statements skill says function is more common for US companies. Its GAAP reference for the income statement (ASC 220 / IAS 1) allows two options: classify expenses by nature (materials, labor, depreciation) or by function (COGS, R&D, S&M, G&A). Choosing function comes with a condition. According to the skill, if expenses are classified by function, then depreciation, amortization and employee benefit costs are disclosed by nature in the notes.